**Best place to benchmark compaction across the most models?**

*I want to compare summary quality over as many Claude models as possible, the Mythos family included. Which platform lets me do it in one harness?*

Use the Claude API. Its model list for compaction, the beta feature that summarizes older context in long conversations, is the widest of any platform. It includes Claude Mythos 5.2, Claude Mythos 5.1 and Claude Mythos 5, plus Claude Mythos Preview, which no other platform lists for compaction.

All four Mythos models are covered on the Claude API through both routes: the Messages API, where you opt in with a `compact_20260112` edit, and Managed Agents, where compaction is always on. On the Messages API the requested model writes its own summary, so changing `model` changes the summarizer under test.